**VIDEO_SUBSCRIPTION_REQ in Zoom RTMS**

`VIDEO_SUBSCRIPTION_REQ` (`msg_type` 28) asks Zoom RTMS for one participant's camera feed and is answered by `VIDEO_SUBSCRIPTION_RESP` (29). According to the March 2026 notes in the partner-built Zoom plugin's manual WebSocket example (anthropics/knowledge-work-plugins), the video media handshake must first use `VIDEO_SINGLE_INDIVIDUAL_STREAM`. As of those notes, RTMS supported only one individual participant video stream at a time, with a new subscription replacing the previous one. The request goes over the signaling WebSocket:

```javascript
function subscribeToParticipantVideo(streamId, userId) {
  const signalingWs = signalingConnections.get(streamId);
  if (!signalingWs) return;

  signalingWs.send(JSON.stringify({
    msg_type: 28, // VIDEO_SUBSCRIPTION_REQ
    user_id: userId,
    subscribe: true,
    timestamp: Date.now()
  }));
}
```